`ANTHROPIC_BASE_URL` and `--base-url` both point `ant`, the Claude Platform command-line tool, at a different API host. The first is an environment variable, and the second is a flag passed on the command line. Either one changes where the CLI sends its API requests. One exception applies in the latest version of `ant`: a request made with `--profile`, with no key or token piped in, ignores the environment variable but still honors the flag.